A podcast network's show-notes generator runs on Claude Managed Agents. Its agent, the stored and versioned configuration that sessions are started from, pins inference to one geography through `inference_geo` in its `model` object. A producer asks for one episode to be drafted with `claude-opus-5-6`, so the developer starts that session with a model override. The `agent` object in the response, which reflects the configuration after overrides, shows no pin.

An `agent_with_overrides` override replaces the whole `model` object. With `inference_geo` left out, the pin is cleared for that session, and inference follows the workspace's default geo. The stored agent is unchanged. To keep the geography, repeat it in the override (Python SDK):

```python
session = client.beta.sessions.create(
    agent={
        "type": "agent_with_overrides",
        "id": agent.id,
        "model": {"id": "claude-opus-5-6", "inference_geo": pinned_geo},
    },
    environment_id=environment_id,
)
```

The value is validated against the workspace's `allowed_inference_geos` at session create.